**I save my Claude request to a database, load it later to resume the turn, and get `resumption_request_changed`. The values are identical. What gives?**

Check the key order. In Resumable Messages (beta, header `resumption-2026-10-08`), a resuming request, the call that continues a stopped turn with its resumption token, must keep the JSON keys in `tools` and `output_config` in the same order as before. Matching values are not enough for those two fields.

Some JSON libraries and databases reorder keys, and the request can then return `resumption_request_changed`. Compare the serialized `tools` and `output_config` from the original request with what you send after the database round trip. If the order differs, change how you store or serialize them so that it survives.